Blue first, green second, red last: that is the byte order assumed when the partner-built Zoom plugin's Send Raw Video example (Windows Video SDK skill, anthropics/knowledge-work-plugins) reads pixels for conversion to YUV420. The pixel at column `x` and row `y` begins at `(y * width + x) * 3`, because three bytes make up each pixel. The function built on this BGR layout is `RGBToYUV420`, whose reads look like this:

```cpp
int rgbIndex = (y * width + x) * 3;
int B = rgb[rgbIndex + 0];
int G = rgb[rgbIndex + 1];
int R = rgb[rgbIndex + 2];
```